**Q: I'm on Windows and I remember that backgrounding a Claude Code session lost whatever was running. Attaching to stopped sessions also gave me a blank screen. Still true?**

Both problems were addressed in Claude Code v2.1.195. In-flight background work began carrying over when you background a session on Windows too. Attaching to a stopped session, meaning entering its full conversation from agent view (`claude agents`, in research preview), began switching immediately instead of showing a blank screen for up to five seconds.

A third fix in v2.1.195 concerned the supervisor, which manages background session processes: one that couldn't accept connections began exiting and releasing its lock on its own.